"It doesn't work" is the entire message a freelance developer receives from a client whose Zoom Contact Center integration has broken. Before guessing, he can use the five routing questions that the Zoom plugin, a partner-built Claude plugin, says to ask first in its Contact Center forum-questions reference:

1. Surface: the Contact Center app in the Zoom client, a web SDK/campaign embed, Smart Embed, or a REST API workflow.
2. Runtime: web, Android or iOS, plus the exact SDK version.
3. Auth context: app type, scopes, token owner and Contact Center admin role.
4. Resource target: queue/flow/engagement IDs and the expected channel (`voice`, `video`, `chat` or callback).
5. Failure proof: the exact endpoint or event, the full response code and message, and one representative payload.

He sends the client all five at once and waits for the answers before suggesting a fix.